**Decision guide: which tool answers your sensitivity label question?**

Sensitivity labels (MIP labels) are classifications such as Confidential that Microsoft Purview Information Protection applies to files. For a Claude Enterprise organization, three tools touch them, and each answers a different question.

**"Which labels did this file have when it was uploaded?"** Use the Compliance API, where labels are in beta. It covers Word, Excel, PowerPoint, and PDF files that members add to a chat or project. No Microsoft Purview setup is required, because Anthropic takes the labels directly from the file.

**"Can uploads be allowed or denied by label?"** Use label checks in Inference hooks. The Compliance API's label field reports what a file carried at upload, and the allow or deny decision belongs to the hooks.

**"What is this label called?"** List your labels in Microsoft Purview and match on `label_id`. A Compliance API entry may include `label_name`, but that is the name saved in the file and might not equal the Purview display name.

**"Is this file definitely unlabeled?"** The Compliance API's `purview_sensitivity_labels` field cannot settle this alone. Even when its `type` is `found`, the `labels` array is capped at 16 entries and may be incomplete or empty.

**"What label did this text come with?"** Some content that reaches Claude purely as text has no labels in the Compliance API. Examples include:

- Text delivered by Claude connectors.
- Word and PowerPoint files added to a project on claude.ai.
- Word and PowerPoint files attached to a chat that has code execution turned off.